**Aleph works in Claude for Excel too, not just Claude, right?**

Yes. The Claude Marketplace listing for Aleph, a plugin that connects Claude to live finance data for FP&A (financial planning and analysis), states: "Works in Claude and Claude for Excel." Those are the two places it names, so a finance user can reach Aleph from Claude itself or from Claude for Excel. Spreadsheets come up elsewhere in the listing as well. They are one of the data types among its 200+ integrations, and several of its tools have spreadsheet names, such as `clear_spreadsheet_range` and `compare_spreadsheet_versions`.